The build for a car rental chatbot breaks right after a developer changes Claude's instructions from one string into several text blocks. She wrote the blocks as an array literal, every element is a valid `TextBlockParam`, and still the assignment to `System` does not convert.

The cause lies in how the Claude API C# SDK types the system prompt. `System` takes `MessageCreateParamsSystem?`, a union of `string` or `List<TextBlockParam>`. The implicit conversion into that union needs the concrete `List<TextBlockParam>` type, and array literals won't convert. Her elements are fine, and only the collection has to change.

Naming the list type explicitly fixes the build:

```csharp
System = new List<TextBlockParam> {
    new() { Text = rentalPolicies },
    new() { Text = branchLocations },
},
```